Meeting status and SDK callback failures are the two things that an Android integration of the Zoom Meeting SDK should gain observability for, according to the partner-built Zoom plugin for Claude. Adding that observability is placed last, as the fifth of five recommended steps. The recommendation is found in the practical guidance of the plugin's Meeting SDK Android Guide, located at `skills/meeting-sdk/android/android.md` within the plugin in the anthropics/knowledge-work-plugins repository.